**New to OpenTelemetry here. When Claude Code runs my shell script, is there some way for the script to know which trace it's part of?**

There is: read the `TRACEPARENT` environment variable, which carries W3C trace context. While Claude Code's beta tracing is active, it sets this variable for local commands, including Bash, PowerShell, hook and status line commands. Your script can use it to add its own spans to Claude Code's trace.

For a Bash or PowerShell command that Claude runs, `TRACEPARENT` contains the context of the `claude_code.tool.execution` span, which covers the tool's execution. By default, Claude Code sets the variable only when `ANTHROPIC_BASE_URL` is unset or points at the Anthropic API.